`anthropic.MessageBatchErroredResult` represents a failed request in the Claude Message Batches API when using the Anthropic Go SDK. For a value `r` of this type, the API error sits at `r.Error.Error`, which has `Type` and `Message` fields. A type of `"invalid_request_error"` means the request has to be fixed before it is resubmitted. The `result` below is an item from the batch's results stream.

```go
switch r := result.Result.AsAny().(type) {
case anthropic.MessageBatchErroredResult:
    fmt.Printf("[%s] %s: %s\n", result.CustomID, r.Error.Error.Type, r.Error.Error.Message)
}
```